**Omitting `user_profile_id` when creating an external key**

`user_profile_id` may be left out of a Create External Key request (`POST /v1/organizations/external_keys`, Claude API beta) in just one case: the key is your organization's own. Never omit it for a customer's key. A user profile represents one of your customers, and a key created without a profile ID can only be attached to a Workspace that has no user profile. A profile cannot be added to that key later.